**Planning how many places to split a cached Claude prompt**

Someone dividing a long Claude API prompt into separately cached parts faces a ceiling but no per-part charge. The ceiling is four markers per prompt. As for cost, only the amount of content cached and read matters, alongside ordinary input tokens for uncached text, so a second or third marker adds nothing to the bill by its mere presence. These markers are called cache breakpoints, and each one is placed with a `cache_control` parameter.